Pulling a contract's amendments from a connected system, rather than from uploads, is described but labelled "coming soon". The document repository route means searching by filename or counterparty name, matching names such as "Addendum", "Amendment No. 1" or "First Amendment", and sorting on file date or filename numbering. The CLM (contract lifecycle management) route means finding records by agreement title or counterparty and using metadata execution dates for chronology. Both plans appear in the amendment-history skill of the commercial-legal plugin in Anthropic's claude-for-legal repository.